A `Read` deny rule is a Claude Code permission rule, and it can exclude one file from the editor context that the Claude Code CLI sends while connected to VS Code. That context is the editor selection and the active file's path. Add the rule for the path of a sensitive file such as `.env`. Claude Code then applies it to the selected text and to the open-file notice, but only on a best-effort basis.